**Worked example: one Claude API turn that mixes web search with a shell command**

A developer asks an agent built on the Claude API: "Which version of this library is installed here, and is there a newer release?" The request enables two tools. `web_search` is server-executed, meaning Anthropic runs it. `bash` is an Anthropic-schema client tool: Anthropic publishes its schema, and the developer's application runs the commands. It was chosen over a homemade shell tool because standard operations like bash have trained-in schemas, which Claude calls reliably.

**Step 1.** Suppose Claude issues both calls in one parallel group: a shell command to list the installed version and a search for the latest release.

**Step 2.** The response arrives with `stop_reason: "tool_use"`. It holds a `tool_use` block for `bash` and a `server_tool_use` block for the search. The search has no result block, because a group that combines a server tool with a client tool hands control back before the server tool runs.

**Step 3.** The application runs the shell command and sends a new request with the output in a `tool_result` block.

**Step 4.** With the client result in hand, the API executes the pending search. The server-side loop may go on from there. The model can read the hits, decide they are insufficient and search several more times within that single request, with no involvement from the application.

Both halves of the question needed a tool. The installed version lives in an existing system, the local machine, and tool use is how a plain-language request reaches such a system. The newest release is fresh data that has to be fetched.